**Claude Fable 5.1: how much can I send in, how much comes back, and can it look at screenshots?**

The context window of Claude Fable 5.1 holds 1M tokens. A response can be up to 128K tokens long, and that figure is the limit for the synchronous Messages API. Screenshots are fine, since the model takes both text and images as input. What it returns is text only. A request could therefore pair a long codebase excerpt with a picture of an error dialog, and Claude Fable 5.1 would answer in writing, within the 128K-token output cap.